When users shouldn't see a failed request just because a kept turn was edited after compaction, let the Claude API discard the invalid thinking and carry on. The loss stays visible: each discarded block gets an entry in `input_transformations` whose reason is `"prefix_binding_mismatch"`, and a `path` pointing into a kept turn shows that a condition wasn't met for its thinking. On Claude Fable 5.1 and other preserved-thinking models, this is the `"drop_block"` value of `thinking.block_binding.prefix_mismatch_behavior`, a beta setting under the header `thinking-binding-controls-2026-08-01`.